More than two fixed parameters is the warning sign that a scientist may have over-constrained a research problem. The count comes from a 10-minute exercise in which system, question, tool/method, application, timeline and resources are each labeled FIXED (must stay) or FLOATING (could change). That exercise is the Parameter Inventory, which opens the Parameter Fixation Strategy as its Phase 1, within the scientific-problem-selection skill of Anthropic's Bio-Research plugin.